**I assumed Anthropic's sample ticket classifier just returns a category label. Correct?**

No. The sample ticket-classification prompt on Anthropic's customer support solutions page asks for an analysis before the label. Inside `<classification_analysis>` tags, the model is told to quote the most relevant parts of the ticket, note how each category relates to it, argue for and against each category, and rank the top 3 most likely categories. The final answer follows in this structure:

```
<classification>
<category>Your chosen category goes here</category>
<reasoning>A concise summary of your reasoning for choosing this category</reasoning>
</classification>
```

The response therefore holds the full analysis, the chosen category and a short summary of why it was chosen.